**Helpers that are safe only in the `interactive` context in Claude Desktop on 3P**

Some credential helpers can run safely only when `CLAUDE_HELPER_CONTEXT` is `interactive`, which means a user has started a session and is present. For such a helper, the default behavior of Claude Desktop on 3P is a problem, because the app re-runs the token-printing executable mid-session after a credential is rejected. An administrator can have the app hold the cached credential until a new session begins and display an expiry prompt instead. That is done by giving `inferenceCredentialHelperSilentRefreshEnabled` the value `false`.